A diagnosis that would normally take a senior developer several days, if not weeks, was reached in one conversation with Claude, according to the team involved. The problem was a complex failure in DHIS2, a health information system used for the national TB program in Pakistan across 7 provinces and more than 15,000 facilities. The organization supporting that system, and reporting the result to Anthropic, is the humanitarian group Prosper Global.